**When to use MCP prompts**

Prompts, the user-controlled primitive of a Model Context Protocol (MCP) server, are the choice when you want to implement predefined workflows that users can easily access. Users trigger them through direct actions like buttons, menu options or slash commands. For giving Claude additional capabilities, MCP offers tools instead, and for getting data into the app, it offers resources.